**What goes into each field entry when I describe a non-fillable form for the research-agent demo's PDF skill?**

Every entry in the `form_fields` list of `fields.json` has six properties: `page_number`, `description`, `field_label`, `label_bounding_box`, `entry_bounding_box` and `entry_text`. Together they say which page the field is on, what it is for, what its label reads, where the label sits, where the data goes and what to write there. FORMS.md, in the research-agent PDF skill of anthropics/claude-agent-sdk-demos, uses a last-name text field as its example:

```
{
  "page_number": 1,
  "description": "The user's last name should be entered here",
  "field_label": "Last name",
  "label_bounding_box": [30, 125, 95, 142],
  "entry_bounding_box": [100, 125, 280, 142],
  "entry_text": {
    "text": "Johnson",
    "font_size": 14,
    "font_color": "000000",
  }
}
```